**Switching data sources made the names disappear**

A gym franchise's weekly digest used to read chat messages to list uploads with their classification names. After the developer rebuilt it on the event stream, the names vanished and only identifiers remained.

The Compliance API reports Microsoft Purview sensitivity labels in beta for Claude Enterprise organizations. Each label entry has `label_id`, a GUID, and can include `label_name`, the name stored in the file. File metadata and chat messages can return `label_name`, but the Activity Feed doesn't.

For a file in a chat, calling Get file metadata may supply the name, though not always. Files uploaded before December 9, 2026 have no `label_name`, and some newer files don't store one. Listing the labels in Microsoft Purview gives the display name for each `label_id`, whichever endpoint the entry came from.